**Q: Can I keep my other thinking settings in the object when I turn thinking off in the Claude API? I'd like to just flip the type.**

Changing the type alone won't work if other fields remain. When `thinking.type` is `"disabled"` or `"between_tools"`, the `thinking` object has to hold `type` and nothing else. A request that also carries `display`, `budget_tokens` or `block_binding` gets a 400 `invalid_request_error`.

On Claude Opus 5 or Claude Haiku 5.5, set `thinking` to:

```json
{"type": "disabled"}
```

On Claude Sonnet 5.5, the only model that accepts `"between_tools"`, set it to:

```json
{"type": "between_tools"}
```

Have your code replace the whole object when it turns thinking off, so that no extra field carries over. These three models also need effort at `high` or lower with thinking off.